A consultant plans to commit a legacy assessment to a client's repository and circulate it to managers. The old code has database passwords written straight into its config files, and he wonders whether they will show up in the document.

The code-modernization plugin's `modernize-assess` command tells Claude that discovered credential values never appear in `ASSESSMENT.md`. Its stated reason is that the assessment gets shared and committed.

Masking applies to every section of the file, whichever agent produced the finding. The security-auditor subagent is one origin of such findings, but the Technical Debt section quotes hardcoded config too, so it falls under the same rule. For the credentials themselves, the Security Findings section only points elsewhere, with this line: "Credential inventory in SECRETS.local.md (gitignored; not for sharing)". `SECRETS.local.md` is the separate file where each credential is listed.